# How to roll out Claude Code across an engineering organization

These steps apply once you have chosen a deployment option and configured access for your team.

**1. Make installation trivial.** If your developers work in a custom development environment, build a "one click" way to install Claude Code. That convenience is key to growing adoption. Share the instructions, and have each team member install Claude Code and authenticate with their credentials.

**2. Write down what Claude Code needs to know.** Claude Code understands a codebase better when the organization invests in documentation. The vehicle is the CLAUDE.md file, which describes your codebase and coding standards. Create one in each repository. CLAUDE.md files can be deployed at several levels, so an organization-wide file is also possible.

**3. Decide what Claude Code may do.** Review the security settings, then set permission rules in managed settings to control what Claude Code is allowed to do in your environment.

**4. Start new users on guided work.** Good first tasks are questions about the codebase, smaller bug fixes, and small feature requests. Teach a simple loop for these early sessions:

- Ask Claude Code to make a plan.
- Check what it suggests.
- Give feedback when it goes off track.

A new user might open with a prompt such as: "Make a plan for fixing the date parsing bug in the export module, and show it to me first."

**5. Widen the scope over time.** As people grow used to this way of working, they become more effective at letting Claude Code run more agentically.